Deleting a claude.ai chat takes its messages and attached files, yet some work derived from that chat persists. Whether Claude created a code artifact during the conversation or a user made one by sharing content out of it, the chat delete leaves that artifact standing. A Claude Enterprise organization that wants these gone makes separate Compliance API calls to the Delete code artifact endpoint.